`./scripts/detect-breaking-changes` is a CI job in the Anthropic C# SDK repository (anthropics/anthropic-sdk-csharp). It compiles the generated `Services` and `Models` tests from `main` against the pull request's branch. Because it sees only the generated API surface, CLAUDE.md says the author has to call out any break in hand-written public API: helpers, adapters, credentials or platform clients. When the job fails the same way on the base branch without the PR's changes, the failure is pre-existing drift awaiting release, not something the PR caused.